**Worked example: investigating a quiet hook with test-hook.sh**

Suppose a developer has written `my-hook.sh`, a hook script for a Claude Code plugin, and it appears to fail without reporting anything. The plugin-dev toolkit in anthropics/claude-plugins-official includes `test-hook.sh`, which tests an individual hook script with sample input before deployment to Claude Code. Its general form is `./test-hook.sh [options] <hook-script> <test-input.json>`.

The developer first needs an input file, and the script can generate one for a given event type through `--create-sample <event-type>`:

```bash
./test-hook.sh --create-sample PreToolUse > test-input.json
```

A plain run then looks like this, with the default timeout of 60 seconds:

```bash
./test-hook.sh my-hook.sh test-input.json
```

For more detail, the developer adds `-v` (`--verbose`), and sets a 30-second limit with `-t` (`--timeout`):

```bash
./test-hook.sh -v -t 30 my-hook.sh test-input.json
```

During a run, `test-hook.sh` sets up the environment variables `CLAUDE_PROJECT_DIR` and `CLAUDE_PLUGIN_ROOT`. It also measures execution time, validates the output JSON, shows exit codes along with their meanings, and captures environment file output.

Two of those features line up with the advice that the scripts' README gives for a hook that fails silently. The README says to check the exit codes, which should be 0 or 2, and the tester displays them. It says to validate the JSON output structure, and the tester validates output JSON. The remaining item on that list is to make sure errors go to stderr, which is done in the script with the `>&2` redirection.